In S&P Global's earnings-preview-single skill, color-coding of the y/y Change values in the Consensus Estimates Table is described as strictly mechanical. The CSS class follows the sign of the number:

- negative: `class="neg"` (red)
- positive: `class="pos"` (green)
- zero or N/A: `class="neutral"`

The class must not be overridden based on interpretation. A value of -1.1% is always red, even though the decline is small.